Sofia works on a game studio's very large repository stored on a slow network drive. Claude Code's file searches sometimes run out of time there, and she has been splitting her questions folder by folder to get around it.

Searches made with the Glob and Grep tools have a time limit: 20 seconds by default on most platforms and 60 seconds on WSL. One environment variable, `CLAUDE_CODE_GLOB_TIMEOUT_SECONDS`, sets the timeout for both tools, even though only Glob appears in its name. The value is in seconds.

On her Mac, Sofia allows two minutes:

```bash
export CLAUDE_CODE_GLOB_TIMEOUT_SECONDS=120
claude
```

A variable set in the shell lasts for that terminal session. Placing it under the `env` key of a `settings.json` file applies it every time `claude` runs.